**What's `desktop_project_move`? Saw it on a role grant that nobody remembers making.**

Nobody shared anything; the grant was automatic. "desktop_project_move" is a value of the `basis` field on a `role_assignment_granted` activity in the Claude Compliance API feed (`GET /v1/compliance/activities`), and `basis` explains why a role was granted automatically. This value means the grantee is the owner of a local project that Claude Desktop moved to their Claude account, where it became a private project. If you're counting such moves, note the gap: those recorded before the value existed (November 2026) have no `basis`, so matching on "desktop_project_move" won't find the earlier ones.